Nadia manages a print shop and has three things on her list: choose between two paper suppliers, work out why orders stall before binding, and move staff to a new scheduling system. Three skills in the Operations plugin from anthropics/knowledge-work-plugins line up with these tasks. Skills are domain knowledge that Claude uses automatically when relevant, so she does not invoke them with a slash command.

For the suppliers, `vendor-management` covers evaluating, comparing and managing vendor relationships, including contracts, performance and risk. For the stalled orders, `process-optimization` analyzes and improves business processes by identifying bottlenecks, reducing waste and streamlining workflows. For the new system, `change-management` covers planning and executing organizational or technical changes, with attention to communication, training and adoption.